**Q: I pass `--plugin-dir` to `claude agents`, but subagents and skills from it don't autocomplete in the dispatch input. What am I missing?**

Check your version and where the flag sits. `claude agents` began accepting `--plugin-dir` in Claude Code v2.1.142. It was v2.1.200 that made agent view apply the flag to its own subagent and skill autocomplete in the dispatch input, as well as to dispatched sessions.

That change covered a `--plugin-dir` flag placed after `agents` on the command line. The dispatch input is the field at the bottom of agent view where you describe a new task. Agent view is in research preview.